A user message is the way to give `web_fetch` a new address in Claude Managed Agents (beta). The tool opens only URLs that have already appeared in the session, and the text of a user message counts. Three nearby places do not: the system prompt, the agent's configuration (an `allowed_domains` entry included), and a file attached to a user message. If the agent must fetch `https://help.example.com` and that URL has not come up yet, put it in the message text.